A developer searches the codebase for a function she merged herself last week and gets zero results. She begins to suspect that someone reverted her change, though nobody remembers doing so.

An example GOTCHA, the one-line entry type for tool surprises in the `lessons.md` template of Anthropic's On-Call Kit, covers this situation. Its rule: "When evidence says something impossible, suspect the measuring instrument first." The illustration, marked as an example and dated 2026-06-08, is a team's code-search tool that silently treats files containing multibyte UTF-8 as binary and returns no matches for them. In that example, an hour was lost to phantom "reverted" code. Applied here, the developer should question whether her search tool is reading the file at all before she goes looking for a revert.